More than half a million code submissions reviewed and roughly 9,000 services moved to newer platforms: these are the totals that Anthropic reports for one year of agent work, carried out under human oversight, in the year leading up to its customer case study. The work consisted of wide-scale autonomous changes run by Claude at Mercado Libre, the e-commerce and financial technology company that the case study covers.